A training coordinator opens her generated onboarding deck and finds a few slides grouped under a heading she never created, sitting apart from "Welcome" and "Benefits".

She has hit a stray "Default-N" section. The pptx skill in Anthropic's anthropics/skills repository describes how sections, the named groups of slides, work in pptxgenjs. Call `pres.addSection({ title })` just before that section's first slide, then pass `sectionTitle` on every `addSlide`:

```js
pres.addSection({ title });
pres.addSlide({ masterName, sectionTitle });
```

Two things put slides in the stray group. One is a slide added without `sectionTitle`. The other is a long table that auto-pages: when all sections are declared up front, its continuation slides land in a "Default-N" section. The coordinator should check each `addSlide` call for `sectionTitle` and move each `addSection` call to just ahead of that section's first slide.